**Configure Third-Party Inference: connecting to Claude Platform on AWS with a key**

**Developer > Configure Third-Party Inference…** opens the in-app configuration window of Claude Desktop on 3P (version 19.9903.0 or later for this provider). To connect to Claude Platform on AWS with a key:

1. In the **Connection** section, set **Inference provider** to **Claude Platform on AWS**.
2. Set **Credential kind** to **Static API key** or **Helper script**, and fill in the connection fields.
3. Click **Test connection**. A passing test shows how many models the app found.
4. Click **Apply Changes**, then **Save & Restart**.